**Q: The same screenshot worked fine alone, but in a Managed Agents session with lots of images I get `image_dimensions_too_large_error`. I thought the size limit was fixed?**

The limit is not fixed. In the Claude API's beta Managed Agents sessions, a `session.error` event of type `image_dimensions_too_large_error` means the agent went on without an image because its width or height is over the limit, and that limit is lower on a model request with many images. An image that passes on its own can exceed the lower limit in such a request.

This error concerns dimensions, so look at the image's width and height. The error object includes `message`, `retry_status`, and nullable `event_id` and `content_index` fields.